**Recovering from a renamed repository in a Claude Tag Bundle update**

When an update to a Bundle's repository lists fails because a repository was renamed on GitHub, the error response already contains the new names. Swap each outdated name in your list for its replacement and resend the list. The failure is a `400` with `repository_renamed`, and the former-to-current mapping is in `error.details.current_names`. This applies to Update Bundle Repositories in the beta Claude Tag API, which only Claude Enterprise organizations can use.